**Q: Users complain about approval prompts when Claude uploads files to SharePoint. What's the downside of just allowing those tools?**

The prompt disappears, and a shared file can be replaced without anyone being asked. On the local Microsoft 365 connector, `toolPolicy` holds the approval setting for each tool. If it sets `sharepoint_upload_file` or `sharepoint_update_file` to `"allow"`, Claude saves a file from the device without asking the user in the Claude tab. In Claude Desktop 19.9903.0 or later, Claude saves such a file by giving its path, and the app sends the content, so Claude can replace a shared file with content it hasn't read. The same `"allow"` also lets Claude publish HTML pages on SharePoint sites without asking.